**"Cross-SDK Messages Not Arriving" in the Zoom Video SDK command channel**

"Cross-SDK Messages Not Arriving" is a troubleshooting entry in the Zoom plugin's Video SDK Web command channel guide, kept in Anthropic's knowledge-work-plugins repository. The command channel passes custom messages among participants in the same session, including between the Web SDK and the Linux or Windows native SDKs. For messages lost between such platforms, the entry names a version mismatch or timing issues as the cause. The fix it recommends is adding a server-side polling fallback, in which the client checks a server endpoint repeatedly for the data.